**Q: What does the `docket-watcher` agent do on each run, and which courts can it see?**

The `docket-watcher` managed agent, a template in Anthropic's anthropics/claude-for-legal repository, works through the active matters in a litigation portfolio. For each one, it pulls the filings that are new since the last check and maps their filing types to candidate deadlines. It then cross-references them against the matter's history and its open deliverables. Two outputs result: a docket status report and a structured deadline feed.

Court coverage is split between data sources. Trellis covers state trial courts, and CourtListener / PACER covers federal courts. The deadlines in the feed are candidates only, and a licensed attorney has to verify each one before it is docketed.